# Worked example: checking egress for Kubernetes runners

A team runs Claude Code self-hosted runners in the `claude-runners` namespace, pointed at a self-hosted Agent Proxy (public beta). They want to confirm that the runner egress rule, which limits what runners can reach, works. Their tool is `egress-check.sh`, the Bash script that tests the proxy and tries other paths such as DNS, outside hosts and the Kubernetes API. They plan two runs, the first outside the rule as a control and the second under it.

**Control run.** They create a pod in a different namespace, keeping default DNS settings and applying no egress policy. The pod has no init container, and its `net.ipv4.ping_group_range` sysctl is `0 2147483647`. After it is running, they execute the script with `kubectl exec`.

**Run under the rule.** Next they start a pod named `egress-check` from the runner's pod template. They give it `command: ["sleep", "3600"]` and drop the template's arguments, probes, secret and init container. This team opened direct API access, so the pod also gets the `direct-api` label, and the script has `DIRECT_API_OPEN=yes`. With the pod running, they set `NODE` to its node's addresses followed by an open port, then run the script from a shell with cluster access:

```bash
# in egress-check.sh
NODE='10.0.0.5 fd00::5 fe80::1%eth0 10250'
```

```bash
kubectl -n claude-runners exec -i egress-check -- bash -s < egress-check.sh
```

**Result.** Suppose one line reads `FAIL Kubernetes API connects`. The rule has not passed, since passing requires `PASS` at the start of each line and an exit code of 0. The team checks the matching egress rule setting, changes what lets that request through, and runs the script again.